**Briefing: the Riverside plugin for Claude**

Riverside is a podcast and recording platform, and it has a plugin in the Claude marketplace. The plugin's listing is at claude.com/marketplace/plugins/riverside, under the name "Riverside", and it carries the label "Anthropic verified".

The listing describes the plugin this way: "Riverside podcast and recording platform. Browse recordings, search transcripts, manage content, and publish clips to YouTube, TikTok, and Instagram."

That description names four capabilities:

1. **Browsing recordings.** A user can look through recordings.
2. **Searching transcripts.** A user can run searches over transcripts, the written text of what was said in a recording.
3. **Managing content.** The listing gives content management as a capability in its own right.
4. **Publishing clips.** A clip is a short excerpt of a longer recording, and the plugin can publish clips to outside services.

Publishing is the only one of the four for which the listing names destinations. There are three of them: YouTube, TikTok, and Instagram. The first two capabilities, browsing and searching, are ways of finding material, one working on the recordings and the other on their transcripts. The last two, managing and publishing, are ways of acting on material, with publishing being the step that sends a clip out to an audience on one of the three named services.